A hearing-aid maker on Claude Enterprise has scheduled its activity dashboard for the end of the quarter. The developer proposes leaving every Claude setting alone until the dashboard code is finished.

The timing matters, because enabling the Compliance API is the step that starts activity recording for an organization. If the team wants recording under way while the code is being written, the API has to be enabled first.

For Claude Enterprise organizations, the same step has a second effect that the team should know about in advance: it starts transcript capture for local sessions, which are sessions on users' machines. The primary owner enables the API on the claude.ai API settings page, or a parent organization owner does so on the API keys page of admin.claude.com under Centralized Management. Enablement cascades from the parent to every linked organization.